**Which three Agent Platform IDs are labeled limited availability?**

The limited availability label is attached to `claude-mythos-5`, `claude-mythos-5-1` and `claude-mythos-5-2`, which are Claude Mythos 5, 5.1 and 5.2 on Claude Models on Google Cloud (Google managed). Anthropic's support article at support.claude.com/articles/14604842 is linked from that label. One other family shares those version numbers and follows the same ID pattern: `claude-fable-5`, `claude-fable-5-1` and `claude-fable-5-2` call Claude Fable 5, 5.1 and 5.2 on Google Cloud's Agent Platform.